Claude Models on Google Cloud (Google managed) and Microsoft Foundry (hosted on Anthropic) both offer threshold compaction in beta through the Messages API. Threshold compaction is the Claude Platform feature that summarizes older conversation context on the server, partway through an ordinary request, once input tokens reach a threshold the developer sets. The supported models are identical on these two platforms: a Claude model that can use threshold compaction on one of them can use it on the other.